**Serving settings from one internal server**

Every settings change at Darius's engineering consultancy means editing Claude Desktop's configuration for each group of machines. He wants the app to get its settings from a server his team runs.

Claude Desktop on 3P (third-party mode) can take configuration keys returned from a bootstrap server. The keys that set this up form the Source category:

- `bootstrapEnabled`: Use bootstrap config
- `bootstrapUrl`: Bootstrap config URL
- `bootstrapOidc`: Bootstrap OIDC parameters
- `bootstrapHeaders`: Bootstrap request headers
- `bootstrapHeadersHelper`: Bootstrap headers helper script
- `trustBootstrapDelivery`: Trust bootstrap-delivered settings

None of the six is marked as working with the Admin Console. Darius puts his server's address in `bootstrapUrl`. Some delivered keys, such as `inferenceCredentialHelper`, apply only after the user approves them, unless machine-scoped device management set that address; `trustBootstrapDelivery` overrides that default.